**`GITHUB_TOKEN` and `GITHUB_PERSONAL_ACCESS_TOKEN` in the observability agent**

`GITHUB_TOKEN` is the name under which the Claude Cookbook notebook "The observability agent" (September 12, 2025; Claude Agent SDK, Python) stores a GitHub Personal Access Token in `.env`. Calling `load_dotenv(override=True)` loads it. The GitHub MCP (Model Context Protocol) server container receives the value under a different name, `GITHUB_PERSONAL_ACCESS_TOKEN`, which appears twice in the server config: in `env` and after Docker's `-e` flag.

```python
load_dotenv(override=True)
github_mcp = {
    "github": {
        "command": "docker",
        "args": ["run", "-i", "--rm", "-e", "GITHUB_PERSONAL_ACCESS_TOKEN",
                 "ghcr.io/github/github-mcp-server"],
        "env": {"GITHUB_PERSONAL_ACCESS_TOKEN": os.environ.get("GITHUB_TOKEN")},
    }
}
```